Keeping up with the newest findings in one area of medicine or pharmaceuticals is a typical reason to add a research connector to Claude. For this need, a user can ask Claude about the field and receive answers grounded in peer-reviewed articles through Scholar Gateway (Beta). Wiley provides the connector, Wiley content is all that the Beta reaches, and a Wiley subscription is a condition of access.